Deployment runs form the audit trail of a deployment in Claude Managed Agents (beta header `managed-agents-2026-04-01`). The platform writes one such record, identified by an ID beginning with `drun_`, for each trigger attempt. It does so whether the attempt created a session or was rejected. Because the record exists in both cases, a developer can review failed triggers independently of the session lifecycle. A typical ID looks like `drun_01abc124`, and it is distinct from the `depl_` ID of the deployment itself.